**Q: My understanding is that if `lesson.json` contains an answer box, the `k12-lesson-plan-creation` skill has to render it with one fixed look. Is that how it works?**

No. In anthropics/k12-teacher-skills, the skill's `rendering/claude-artifact.md` treats the blocks in `lesson.json` as descriptions of what a thing is, not of how it looks. An answer box only means room to write, and Claude is told to design each block in whatever way serves the page. What stays fixed is the content. `lesson.json` is the content of the lesson, so everything in one of its documents must appear in that document's Claude Doc or on its Design pages, and any shared wording is used word for word.